**Referring to a document while chatting**

A user of the CLI chatbot built with the Model Context Protocol (MCP) in Claude Academy's "Claude with Amazon Bedrock" course can point at a particular document from within a prompt. Entering the `@` character shows the choices, all carrying the label "Resource": for example `plan.md`, `spec.md`, `outlook.md`, `financials.md`, `design.md` and `deposition.md`. The feature is called a document mention, and its form is `@doc_name`.

```
@plan.md
```